# Code Review: A Python Function That Routes Claude Requests

A pull request adds a helper that decides whether a request goes to the Claude Batch API or to the interactive path. The `job` fields are the application's own.

```python
def choose_path(job):
    if job.input_tokens > 50_000:
        return "batch"
    return "interactive"
```

**Comment 1: size is the wrong test.** The deciding question is whether someone is waiting for the answer. Batch results arrive any time within 24 hours, so a large request from a user in a chat window still has to stay interactive, and a tiny request from a nightly job should be batched.

**Comment 2: small background jobs lose the discount.** The Batch API cuts the price of every token by 50%, and that covers tokens read from the prompt cache. Our evaluation runs, backfills and the recurring issue-triage job are unattended agent work. For that category only prompt caching is a bigger saving among the levers that leave quality untouched.

**Comment 3: three features can't be batched.** Fast mode, message threads and Claude Managed Agents sessions do not combine with batching, so the function must check for them. Most other cost levers do combine with it and need no special case.

Suggested revision:

```python
def choose_path(job):
    if job.someone_is_waiting:
        return "interactive"
    if (job.uses_fast_mode
            or job.uses_message_thread
            or job.is_managed_agents_session):
        return "interactive"
    return "batch"
```

**Comment 4: caller responsibility.** Any code that receives `"batch"` must tolerate the full 24-hour window rather than assume a quick result.